# Review: a non-interactive Claude Code job

A teammate submits this line for a scripted run:

```bash
MAX_THINKING_TOKENS=0 claude -p "Summarize the failing tests" --effort xhigh
```

**Comment 1: the two settings conflict.** `MAX_THINKING_TOKENS=0` turns extended thinking off, while `xhigh` is an effort level above `high`. On a model that doesn't accept that pairing, the request can fail with `API Error: Effort 'xhigh' isn't available with thinking turned off on this model`. Because a `-p` run is non-interactive, the hint on that error reads `use --effort high (or the effortLevel setting)`; the Claude Desktop app's sessions get `you can lower effort to High` instead. Pick one of these:

```bash
MAX_THINKING_TOKENS=0 claude -p "Summarize the failing tests" --effort high
```

```bash
unset MAX_THINKING_TOKENS
claude -p "Summarize the failing tests" --effort xhigh
```

The second version also needs `"alwaysThinkingEnabled": false` gone from settings if it is present.

**Comment 2: keep stderr if you add an advisor later.** An advisor model that ranks below the main model remains selected, but Claude Code leaves it off the main model's requests. A non-interactive launch with the `--advisor` flag doesn't stop for this. Provided the run isn't a background session, it proceeds and prints to stderr:

```text
"<advisor>" cannot advise "<main model>" (the advisor must be at least as capable as the main model). The advisor will not be used for the main model.
```

A job that discards stderr loses this warning. In an interactive session, the same text goes only to the debug log.